# Case study: a Claude Desktop fleet that lets users switch providers

An IT team kept its cloud provider keys so that each Claude Desktop user could choose between the cloud provider and Claude Enterprise at sign-in.

**Gateway settings.** The company used a Claude apps gateway, and its gateway policy placed Claude Code settings under the `code` key. The team therefore left `forceLoginMethod` and `forceLoginGatewayUrl` in Claude Code's managed settings, since Code sessions with the cloud provider need them under that arrangement. It accepted that Code sessions in Claude Enterprise would use the gateway too. Without the `code` key, the right step is to remove both keys, as when moving everyone.

**First ticket.** A user reported that nothing had migrated and that no error had appeared. Claude shows none in that situation, so the technician read `main.log`, which usually has the reason, and went through the known causes. `importThirdPartyHistoryIntoOrgUUID` had arrived as a device policy, and the user hadn't signed in to another organization. Claude had opened with the cloud provider because the user had never clicked **Or sign in with Claude.ai**.

**Second ticket.** On another computer the welcome screen didn't offer that option. That points to `disableDeploymentModeChooser` still being set or `deploymentMode` being `3p`. The team removed both from the policy and also stopped its bootstrap server from returning `disableDeploymentModeChooser`.

**Exit route.** The same two keys appear in the rollback for a switching fleet. After restoring the earlier configuration, including Claude Code's managed settings, the team would set `deploymentMode` to `3p` and `disableDeploymentModeChooser` to `true`, and Claude would open with the cloud provider for everyone.